Semantic Versioning 2.0.0 is the convention that the Anthropic Terraform provider generally follows, though some backward-incompatible changes can ship in a minor version. Because the provider is in beta, resource types and their arguments can also change in ways that require you to update your configuration. Commit your lock file so that you choose when to take a new release.